On-call engineers at a video streaming startup get chat messages from an agent that investigates outages. The channel floods with notes about each upcoming step, and the actual cause ends up buried at the bottom.

Claude Opus 5 narrates readily during agentic work. It tends to announce what it is about to do, and its per-message output in agentic sessions is often longer than prior models'. To tune narration down, the prompt should describe the cadence and shape wanted:

```text
Before your first tool call, say in one sentence what you're about to do. While working, give a brief update only when you find something important or change direction. When you finish, lead with the outcome: your first sentence should answer "what happened" or "what did you find," with supporting detail after it for readers who want it.
```